# Decision guide: no shell found by Claude Code on Windows

The message "Claude Code on Windows requires either Git for Windows (for bash) or PowerShell" appears when Claude Code finds neither shell. Either one is enough, as Git for Windows is optional and the PowerShell tool covers for a missing Git Bash. Pick the case that describes your machine.

**You don't need Bash.** Install PowerShell 7 from https://aka.ms/powershell. It provides `pwsh`.

**You work with Bash-based scripts and tooling.** Choose Git for Windows, because installing it enables Claude Code's Bash tool. Download it from git-scm.com/downloads/win, select "Add to PATH" during setup, and restart the terminal when the install ends.

**Git is installed, but Claude Code misses it.** Compare its location with the search order that applies while the `CLAUDE_CODE_GIT_BASH_PATH` variable is unset:

1. `C:\Program Files\Git` and `C:\Program Files (x86)\Git`, the default install locations.
2. The `bin\bash.exe` of whichever Git installation provides the `git` on your `PATH`.

**Git lives inside your project.** Step 2 deliberately skips a `git` in the launch folder, and a `git` beneath it when the path includes `node_modules` or a virtual-environment folder like `.venv` or `env`. This prevents Claude Code from running an executable that a project put there. To use such a Git, set `CLAUDE_CODE_GIT_BASH_PATH` to its `bin\bash.exe` in the `env` block of settings.json.